Kenji maintains an internal search tool that matches keywords in paper excerpts. He wants to turn each excerpt into a list of numbers that a vector database can store, as the first step toward a Claude agent built with LangChain in Python.

Those lists of numbers are embeddings. The Claude Cookbook tutorial "Claude RAG agents with LangChain v1" (March 14, 2024) gets them from Voyage AI. With `langchain-community==0.0.27` and `voyageai==0.2.1` installed, it connects to Voyage AI and defines an `embed` object:

```python
from langchain_community.embeddings import VoyageEmbeddings

VOYAGE_API_KEY = "<YOUR_VOYAGE_API_KEY>"
embed = VoyageEmbeddings(voyage_api_key=VOYAGE_API_KEY, model="voyage-2")

vec = embed.embed_documents(["ello"])
len(vec[0])
```

The `voyage_api_key` argument takes a Voyage AI key, which is separate from the key for Claude, and `model` selects `voyage-2`. The last two lines create a test embedding and check its length, which was 1024 in the tutorial.